**Avoiding repeated permission dialogs when a skill reads its own files**

A permission dialog on every read of a bundled script or reference file disrupts any Agent Skill that ships resources in addition to its `SKILL.md`. The problem arises in agents whose permission system gates file access, because the model's read of a bundled file asks the user for confirmation like other gated reads. The fix is permission allowlisting: the agent adds skill directories to its allowlist, and the model can then read bundled resources with no confirmation prompt.